Per-case reads, meaning judgments drawn from which individual eval cases passed or failed, are never a valid basis for cutting Claude's effort setting in a cost-reduction search. At lowered effort the failing cases change between runs, so any single case's outcome says little. The decision needs aggregate non-inferiority instead: overall results at the lower effort that are no worse than the incumbent's, measured across multiple eval runs.